Sending a bearer token to a remote MCP server from a Cowork plugin is done with a `headers` object on an HTTP-type entry:

```json
{
  "mcpServers": {
    "api-service": {
      "type": "http",
      "url": "https://api.example.com/mcp",
      "headers": {
        "Authorization": "Bearer ${API_TOKEN}"
      }
    }
  }
}
```

Reaching Asana over server-sent events takes `"type": "sse"` with the URL `https://mcp.asana.com/sse`. Launching a local Node server instead calls for `"command": "node"`, `"args": ["${CLAUDE_PLUGIN_ROOT}/servers/server.js"]` and an `env` map, the stdio form. These three shapes are the `.mcp.json` examples in Anthropic's create-cowork-plugin skill.